Whether Claude Managed Agents can run with zero data retention depends on two questions: is it self-hosted, and is it under Legacy ZDR? A yes to both describes the only eligible case. Any other answer leaves the beta product and its agent toolset (the built-in shell, file and web tools) with the status "Not eligible" for zero data retention, which is abbreviated ZDR.